The head of member services at a regulated health business has customers who phone in, customers who type into a chat window, and customers who send long emails. He wants one kind of automated help that covers all three and is comparing vendors. Lorikeet, which has a plugin listing in the Claude marketplace on claude.com, describes itself in terms that match his question. According to that listing, Lorikeet is a platform that complex and regulated businesses use to provide their customers with a universal concierge. It delivers that concierge by means of AI agents, and the listing names three channels that the agents work across: voice, chat and email. Those channels correspond to his phone calls, chat window and inbox. This description is Lorikeet's own account of its platform.